The legal-hold skill in Anthropic's litigation-legal plugin (claude-for-legal repository) gives departed custodians special handling during a refresh. A custodian is a person under the hold; if one has left the company since the last refresh, the skill flags a preservation action item. It records the item in the matter's `history.md` as a separate entry requiring action. The reason is that the departing employee's files and email archive need to be preserved at the IT level, not just through a notice to that person.